**I've been arguing that our logging stack deserves the same protection as our most critical systems. Am I overdoing it?**

You're in line with Anthropic's advice. In "Seven security projects for defenders to start now" (December 2026), Cybersecurity Lead Michael Moore warns that logs themselves can be compromised or altered. He recommends protecting observability infrastructure at least as strongly as your most critical systems, so equal protection is the minimum he suggests. He also says teams should have backup plans for what happens if that infrastructure is compromised or becomes untrustworthy.